An outage thread about failing nightly builds has had no replies for more than a day. Mei, who maintains the build system, wants to know whether that silence is enough to flag it as abandoned.

It is not. In Anthropic's On-Call Kit, the `ONCALL.md` policy says that calling an incident `stale` (looks abandoned) "takes three legs, never silence alone":

1. The record or thread has been quiet for at least a period the team sets; the template placeholder is `{{24h}}`.
2. Nothing in the alert channels has named it in the last hour.
3. Its specific symptom is absent from current data.

The third leg counts only if the relevant run or window actually completed, because "not failing yet" is not "passing". If tonight's build is still running, Mei has at most two legs, and Claude is not to report the incident as stale.